Telling a deleted project from a private or unnamed one takes more than the name column. On the Claude Enterprise Analytics API endpoint for the new projects experience, `/v1/organizations/analytics/projects`, all three kinds return `null` for `project_name`. Deletion shows in a second field, which otherwise reads `active` or `archived` and turns `null` once the project is deleted. That field is `project_status`.